**The session went off track partway through. With the TypeScript Agent SDK, can I branch from an earlier message instead of copying everything?**

Give `forkSession()` an `upToMessageId` option. The fork then holds the transcript up to and including the message whose `uuid` matches. Without the option, the entire transcript is copied.

That `uuid` can come from two places: a message returned by `getSessionMessages()`, which reads a past transcript, or a `uuid` that you set yourself on a streamed `SDKUserMessage`.

```typescript
import { getSessionMessages, forkSession } from "@anthropic-ai/claude-agent-sdk";

async function branchEarly(sessionId: string) {
  const messages = await getSessionMessages(sessionId, { limit: 10 });
  const cutoff = messages[messages.length - 1];
  return forkSession(sessionId, { upToMessageId: cutoff.uuid });
}
```

An ID that matches no message in the transcript makes `forkSession()` throw.